An older generic may belong in a competitive map only as baseline care, with little chance that the drug under study will replace it or be compared with it. A marketed Level 2 drug of that kind gets neither a paragraph nor a category table row, just a 1-2 sentence bullet under "Other programs", though the usual first treatment retains its Main rivals table row. Doubtful cases get the paragraph. The asset-comps workflow in `anthropics/life-sciences` gives Claude this instruction and calls the group minor standard-of-care drugs.